**When the runner token check fails**

The runner token check confirms that a Claude Code self-hosted runner registers through the self-hosted Agent Proxy (public beta), using `last_poll_at` in `/healthz` and `claude self-hosted-runner decode-token`. It also fails if the runner keeps logging `Poll failed` with a connection error that doesn't name the proxy. After a failure:

1. Update every copy of the proxy.
2. Check that no device removes headers or query parameters.
3. Replace the runner.

If that doesn't help, contact your Anthropic account team.